**Q: I've written plenty of MCP tools in Python but never a prompt. What does a whole prompt function with an argument look like?**

A prompt on a Python Model Context Protocol (MCP) server has three working parts: arguments described with `Field`, an f-string that builds the text, and a returned list of messages.

```python
from mcp.server.fastmcp.prompts import base

@mcp.prompt(
    name="format",
    description="Rewrites the contents of the document in Markdown format."
)
def format_document(
    doc_id: str = Field(description="Id of the document to format")
) -> list[base.Message]:
    prompt = f"Reformat the document {doc_id} with markdown syntax."
    return [
        base.UserMessage(prompt)
    ]
```

`doc_id` is the value that the user supplies, and the f-string inserts it into the instructions. The finished text is wrapped in `base.UserMessage` and returned inside a list, matching the `list[base.Message]` annotation.